A freelance translator wants Claude to see two things: the client messages that arrive in Gmail and the manuscript files saved on his laptop. He expects one setting to cover both and is puzzled when he finds two different kinds of setup.

Claude has two types of connectors, the links that let it reach outside tools. Web connectors link Claude to cloud services such as Google Drive, Gmail, Notion, Slack, Asana, Linear and Stripe. Desktop extensions run locally on the user's computer through the Claude Desktop app and give Claude access to local files and native applications. The translator therefore needs one of each: the Gmail web connector for the client messages, and a desktop extension for local file access, used in the Claude Desktop app, for the manuscripts on his laptop.